# How to import an existing federation rule into Terraform

A federation rule binds an external OIDC identity to Anthropic and mints OAuth access tokens for a target identity. A rule that already exists can be brought into the `anthropic_federation_rule` resource of the Anthropic Terraform provider (public beta) by its ID.

**Step 1: Describe the rule in configuration.** This is the provider's documented example, whose values you replace with those of your rule:

```terraform
resource "anthropic_federation_rule" "example_federation_rule" {
  issuer_id = "fdis_01SDCCSbTxrXDpWc1phhtcfK"
  match = {
    claims = {
      event_name          = "push"
      ref                 = "refs/heads/main"
      repository_id       = "123456789"
      repository_owner_id = "987654321"
    }
  }
  name        = "prod-deploy-pipeline"
  oauth_scope = "workspace:developer"
  target = {
    service_account = { service_account_id = "svac_01SDCCSbTxrXDpWc1phhtcfK" }
  }
  workspace_id = "wrkspc_01AbCdEfGhJkLmNpQrStUvWx"
}
```

**Step 2: Check the `target` block.** The target is the identity that tokens minted through the rule act as. Its one required nested attribute is `service_account`. Inside it, `service_account_id` is an optional String that carries the tagged ID of the service account to mint tokens for.

**Step 3: Leave the display name out.** The sibling attribute `target.service_account.service_account_name` is a read-only String. It reports the service account's display name at read time and is ignored on writes, so it cannot be used to choose the account.

**Step 4: Run the import.** Pass `terraform import` the resource address and the rule's ID:

```shell
terraform import anthropic_federation_rule.example_federation_rule '<federation_rule_id>'
```

The first argument joins the resource type and the name given to the block in step 1. The placeholder `<federation_rule_id>` stands for the ID of the existing federation rule.